**`client.Beta.Files.Upload` and the `file.ID` it returns**

`client.Beta.Files.Upload` sends a local file to the Claude API from Go so that a Claude Managed Agents session can mount it. The beta method accepts `anthropic.BetaFileUploadParams`, with the opened file in `File`. The returned `file.ID` is the value that the session's file resource refers to.

```go
csvFile, err := os.Open("data.csv")
if err != nil {
    panic(err)
}
defer csvFile.Close()

file, err := client.Beta.Files.Upload(ctx, anthropic.BetaFileUploadParams{
    File: csvFile,
})
if err != nil {
    panic(err)
}
fmt.Printf("File ID: %s\n", file.ID)
```